Suppose an export tool on a Claude connector lists 12 files in a single result. Claude keeps 10 and leaves the others out, because 10 is the maximum number of files in one download result. Uploads have a matching cap that is enforced differently: the MCP server never receives a call with more than 10 files. From Claude Code, the most that one upload call sends is 8. Both numbers are file-count limits on transfers made through `io.modelcontextprotocol/files`, an experimental MCP extension.